Where does a customer learn the terms of a negotiated deal for Claude on AWS, and where is the deal accepted? The terms come from the customer's Anthropic account representative. Acceptance happens in AWS Marketplace, after the AWS Console finds the offer tied to the account during sign-up and prompts for it. This deal is called a private offer, and the lookup takes place on the service page named **Claude Platform on AWS**. Usage that predates acceptance can't be discounted later.